Task Delegation is the process of strategically dividing work between humans and AI so that the strengths of each are put to use. In Claude Academy's AI Fluency Framework Foundations course, it is one of three components of the broader competency called Delegation, next to Problem Awareness (understanding your goals and the work) and Platform Awareness (knowing what different AI systems can do). Task Delegation is the component concerned with the distribution itself.